**Q: I went through my AI tool's privacy policy back when I signed up. Is there any reason to look at it again?**

Yes, because policies change. The Claude Academy course AI Fluency for Scientists (beta) advises reading the privacy policy of any AI tool you plan to share data with, and then reading it again from time to time.

An AI can help with the rereading. In a new claude.ai chat, give Claude the policy, ask how your data is used and stored and whether it trains models, and request the specific language behind each answer. Then find those quotes in the policy and read the sections around them. On Claude Team or Enterprise plans, ask your administrator which agreement applies and use that document.